**Skipped progress updates in an async tool loop**

A progress update is a `tool_result` with `status: "running"` that carries new output from a slow call, as part of async tools on the Claude Messages API. The loop that manages these calls may skip an update. A skip comes with two duties: the loop keeps the update's output, and it sends no request. In the reference Python loop, this applies once you extend `add_results`, the function that adds results to `messages`, to support progress updates.